**Can Claude turn our spec into something testers can actually click?**

*I run early concept tests and I'm tired of showing participants flat screens. Is there a Claude product that makes a working prototype out of the components we already have?*

Claude Cowork does this. Give it your flow description and your design system's component library, and it builds a clickable HTML prototype from those real components, with navigation wired up so people can move through the flow in a browser. Claude Academy lists it as a design use case, titled "Clickable prototype from real components," and estimates about 15 minutes for it. The workflow is aimed at early concept testing.